**Never seen `schema_enforcement_failed` before. Which features does it belong to, and does every Claude model send it?**

It belongs to structured outputs and strict tool use, the two Claude Messages API features where a response is supposed to follow your schema. In rare cases the output might not match that schema, and `schema_enforcement_failed` is the `stop_reason` value that can tell you when this happened.

The value applies to models later than Claude 5.5. Like every stop reason, it arrives in the body of a successful response, so you find it by reading `stop_reason`, not by catching an error. When you get it, discard the response and don't run any tool calls it contains.